The error `invalid_scope` from `auth.claude.com` means that a Linked billing app's pushed authorization request was refused over its scopes. One cause to check in this Claude Platform OAuth beta is a mix of old and new scopes: the deprecated `org:billing_attribution` sent together with `billing:attribution` or `offline_access`. The deprecated scope has to travel alone. Other causes are a request for a scope that the app doesn't have, and a request sent in the few minutes after a scope change, in which case you wait and send it again.